To run one particular skill on purpose, a user types its name after the `/sales:` prefix:

```
/sales:call-summary
```

Naming the skill is optional, since a skill also starts whenever a request matches what it does. Both routes, the direct command and the matching request, apply to the skills of the Sales plugin that Anthropic publishes in anthropics/knowledge-work-plugins on GitHub.